**The `platform_agent_deployment_*` activity types**

Seven activity types in Anthropic's Compliance API activity feed (`GET /v1/compliance/activities`) cover agent deployments on the API platform:

- `platform_agent_deployment_created`: a deployment was created.
- `platform_agent_deployment_updated`: a deployment was updated.
- `platform_agent_deployment_archived`: a deployment was archived.
- `platform_agent_deployment_deleted`: a deployment was deleted.
- `platform_agent_deployment_paused`: a deployment was paused.
- `platform_agent_deployment_unpaused`: a deployment was resumed.
- `platform_agent_deployment_run_triggered`: a deployment was run on demand.

All seven are valid values for the `activity_types[]` filter.